**Q: We've started running Claude Code sessions in parallel and it feels faster, but how would we tell whether it's really paying off?**

Anthropic's AI-native SDLC playbook (August 21, 2026) suggests tracking both early signals and eventual results for parallel sessions and subagents. There are two leading indicators. One is the number of concurrent sessions per engineer while review quality holds, counted from the OpenTelemetry export. The other is the share of the day an engineer spends steering sessions rather than waiting. The lagging indicator is changes merged per engineer per week. That figure is meant to be read alongside the rework rate, which the playbook says to determine from the pull request history.